**The background auto-update check and git credentials**

The background check is the step of Claude Code's background auto-update that looks for new commits in a plugin marketplace's repository. When auto-update is on for a private marketplace, the check uses the git credential helpers that the user has configured, and it never prompts. The result depends on the kind of remote and helper. For a marketplace on an SSH remote, a key loaded in `ssh-agent` authenticates the check.